Watching the designs for her bookshop's reading series arrive, a marketing assistant notices that they come three at a time with a gap after each set. She asks whether the waiting is deliberate.

It is the pacing recommended by the canva-creator skill in Anthropic's small-business plugin. One calendar row's 3 candidate designs fire in parallel, and then there is a 30-second pause before the next row:

```
Stage 3: row 1's 3 candidates fire in parallel → 30s pause → row 2 →
30s pause → row 3 → … finishes at ~12 designs/minute, well under the
quota.
```

The skill's gotchas file says Canva caps API usage at 100 requests per minute per token and that each design costs about 5 calls. Its example puts this pacing at about 12 designs per minute. Its counterexample fires all rows at once and is rate-limited on post 5.